**Our corporate template comes with some slides already in it. What does a skill built by ppt-template-creator do with those?**

It removes them before building anything. The SKILL.md template that ppt-template-creator (in Anthropic's anthropics/financial-services repository) fills in tells Claude to load `assets/template.pptx`, delete all existing slides first, and then add new slides from the template's layouts:

```python
from pptx import Presentation

prs = Presentation("path/to/skill/assets/template.pptx")

# DELETE all existing slides first
while len(prs.slides) > 0:
    rId = prs.slides._sldIdLst[0].rId
    prs.part.drop_rel(rId)
    del prs.slides._sldIdLst[0]

# Add slides from layouts
slide = prs.slides.add_slide(prs.slide_layouts[LAYOUT_IDX])
```

Each pass of the loop reads the first slide's `rId`, drops that relationship and deletes the entry, repeating until no slides remain. `LAYOUT_IDX` stands for the index of the layout chosen for the new slide.